**How do I control whether Claude asks me before doing things in the desktop Code tab?**

The setting you want is the permission mode. In Claude Code Desktop, the Code tab of the Claude desktop app, it sets how much Claude can do without asking for your approval. You can check the current mode in the row under the prompt box. The modes include:

* **Auto**: a classifier reviews actions in the background and blocks risky ones instead of asking you.
* **Manual**: Claude asks before it edits files or runs commands.
* **Accept edits**: file edits are accepted automatically for faster iteration.
* **Plan**: Claude proposes an approach before starting the work.

Manual has you approve edits and commands yourself, and Plan is useful ahead of a large refactor.